# Decision Guide: Bootstrap Mode or Iteration Mode?

The data-context-extractor skill, part of the Data Analyst plugin in Anthropic's `anthropics/knowledge-work-plugins` repository, generates company-specific data analysis skills for Claude. It offers two modes, and the choice depends on whether such a skill already exists.

**No skill exists yet: Bootstrap Mode.** This mode starts from nothing. The skill has Claude discover the warehouse's schemas, put key questions to the analyst, and generate a first skill with reference files. Requests that trigger it include:

- "Create a data context skill"
- "Set up data analysis for our warehouse"
- "Generate a data skill for [company]"

**A skill exists but needs more context: Iteration Mode.** Here Claude is told to load the current skill, ask targeted questions, and append or update reference files for a particular domain. Requests that trigger it include:

- "Add context about [domain]"
- "The skill needs more info about [topic]"
- "Improve the [domain] reference"

**What Iteration Mode needs first.** The user uploads the existing skill as a zip or a folder, unless it is already in the session, in which case Claude locates it. Claude reads the current `SKILL.md` and reference files to see what is documented, and then asks: "What domain or topic needs more context? What queries are failing or producing wrong results?"

**Gaps that point to Iteration Mode.** The skill lists four common ones: a new data domain (marketing, finance or product, for example), missing metric definitions, undocumented table relationships, and new terminology.